**I was always told a case report form can never be a source document. True under the NIH/FDA template?**

That belief is mistaken under this template. Section 10.1.9.1 of the NIH/FDA clinical trial protocol template, included with the clinical-trial-protocol skill in Anthropic's anthropics/healthcare repository, says: "It is acceptable to use CRFs as source documents." A condition comes with that permission. When case report forms (CRFs) serve as source documents, the protocol should state in that same data collection section which data will be collected on CRFs and which data will be collected from other sources. The template also sets a separate limit: a CRF cannot be the only record that a participant is included in the study.